Priya keeps the books and the phones for a roofing contractor. The company tracks jobs in JobNimbus, uses CompanyCam and QuickBooks Online, and gets most of its new customers from Angi and Facebook ads. She has seen an office tool advertised for Jobber, Housecall Pro and ServiceTitan, and she assumes her setup is left out.

The tool is Zapier for Home Services, a plugin in the Claude marketplace, and its reach is wider than those three systems. According to its listing, it also works through Zapier with JobNimbus, ServiceM8, Workiz, CompanyCam and QuickBooks Online. It handles leads from five places: Yelp, Angi, Thumbtack, CallRail and Facebook Lead Ads. Every product on Priya's list appears there. Individual components of the plugin name their own supported systems, so she should check each one. The job-lookup component, for example, names JobNimbus directly.